Twice the deployment and a 35% drop in downtime from breaking code changes are the results cited for a company that lets 19% of its pull requests be approved automatically. That company is Intercom, which shared the auto-approval figure. The numbers appear in Jason Clinton's July 2026 article on how Anthropic secures its AI-native software development lifecycle, where the Anthropic Deputy CISO offers them as outside evidence for automated review.